**Q: I like strong types. In C# or Java, how does a Claude message thread know which class its structured output should map to?**

You tell it when you create the thread helper. In the C# SDK, the class is the generic type argument:

```csharp
client.Beta.Messages.Thread<T>(...)
```

In the Java SDK, you create the helper with `thread(...)` and name the class through `outputConfig(MyClass.class)`.

Pick the type carefully, since the output format belongs to the helper from creation onward and a later turn can't swap it for another. Message threads are a beta feature of the Claude Messages API: the server keeps the conversation for a short time and later turns send only new messages. The helper adds the `message-threads-2026-08-12` beta header for you.